The 2026 FTI Consulting / Relativity General Counsel Report, as cited in Anthropic's guide "Claude for the legal industry," shows that generative AI use among CLOs (chief legal officers) climbed from 20% in 2023 to 87% in the 2026 report. Anthropic describes this longer-term trajectory as even sharper than the one-year rise in general counsel reporting generative AI use within their teams, which went from 44% to 87%.